**How MCP toolset calls travel in Claude Managed Agents**

An MCP toolset lets a Claude Managed Agents agent call the tools of a Model Context Protocol (MCP) server directly from inside its sandbox. Anthropic proxies each call, the server sends its response, and the agent keeps going. Your application is not part of that path, so there is no round-trip through it. This makes the MCP toolset the choice over custom tools when the agent needs to talk to a SaaS API without routing every call through your own code.